**Q: We're a small shop with a standalone AWS account and never wrote any org policies, so I can skip the policy step for EFS storage, right?**

Check how the account was created first. If it came from **Sign up for AWS (new)**, it isn't standalone: it belongs to an AWS organization whose policies AWS manages. One of them is a resource control policy called `ManagedAccountResourceControlPolicy`, and its `DenyAnyoneOutsideMyOrgAndAWS` statement stops Anthropic from assuming the IAM roles used by customer-owned storage in Enterprise Frontier Safeguards (EFS, beta). In that case the step applies, and Anthropic's account needs an exception.

Before attempting a change, read [Managed policies for your organization](https://docs.aws.amazon.com/accounts/latest/reference/scps-and-rcps-for-projects.html) in AWS's documentation.